Giving on-call staff a diagnosis to start from, instead of a blank page, is the benefit Bronto claims for investigation playbooks. A playbook is attached to a monitor and runs at the moment that monitor fires. Attaching one is among the follow-up steps Claude can take after an investigation, and it does so through the Bronto connector, the Claude marketplace listing for Bronto's observability data platform.